# Code Review: A Python Check of Compaction Loss

**Background.** The agent runs on the Claude API with compaction, the beta `compact_20260112` context edit (`compact-2026-01-12`) that replaces older turns with a summary at a token trigger. The application's own run log, `events`, stores each compaction as a dict with `kind`, `turn` and `summary`. The string `final_context` holds everything in the window when the run ended.

**Submitted code**

```python
compactions = [e for e in events if e["kind"] == "compaction"]
first_summary = compactions[0]["summary"]
kept = answer_key.lower() in final_context.lower()
```

**Comment 1: the check searches the wrong text.** End-of-run context can contain reads that happened after compaction fired. A detail found there may have come from a later tool call, so its presence says nothing about what the summary preserved. Search the summary text itself.

**Comment 2: index 0 is the wrong event.** A long run can compact more than once. The last summary covers the most history, so that is the one to probe for preserved details.

**Comment 3: handle runs with no compaction.** If the context never crosses the trigger, the list is empty and the probe should be skipped.

**Comment 4: print an excerpt.** A summary can carry task state, which a keyword check for facts does not display. In the Claude Cookbook demo of March 20, 2026, the summary gave a task overview, labelled one phase done and the next in progress, and flagged that the second batch of files was read while its note was still unrecorded.

**Revised code**

```python
compactions = [e for e in events if e["kind"] == "compaction"]
if not compactions:
    print("Compaction did not fire this run; probe skipped")
else:
    summary_text = compactions[-1]["summary"]
    kept = answer_key.lower() in summary_text.lower()
    print(kept)
    print(summary_text.strip()[:600])
```